**Code review: a deny statement meant to freeze telemetry destinations on Claude Platform on AWS**

A pull request adds the IAM statement below. Its goal is to stop a role from calling any write route under `/v1/organizations/telemetry_destinations`, the routes that manage where Claude Platform on AWS exports telemetry.

```json
{
  "Effect": "Deny",
  "Action": [
    "aws-external-anthropic:Create*",
    "aws-external-anthropic:Update*",
    "aws-external-anthropic:Delete*"
  ],
  "Resource": "*"
}
```

**Reviewer's comment.** These wildcards leave a gap. `AddTelemetryDestinationWorkspace` and `RemoveTelemetryDestinationWorkspace` start with different verbs, so the deny still allows adding and removing workspaces. They authorize `POST` and `DELETE` on `/v1/organizations/telemetry_destinations/{id}/workspaces/{workspace_id}`, act on the workspace in that path, and function only where the destination's **Workspaces** option is **Selected**. An **All except** list is changed through `UpdateAccountTelemetryDestination`, which `Update*` did catch. `TestAccountTelemetryDestination`, the action for `POST /{id}/test`, also needs its own entry.

Six named actions close every write route:

```json
{
  "Effect": "Deny",
  "Action": [
    "aws-external-anthropic:CreateAccountTelemetryDestination",
    "aws-external-anthropic:UpdateAccountTelemetryDestination",
    "aws-external-anthropic:DeleteAccountTelemetryDestination",
    "aws-external-anthropic:TestAccountTelemetryDestination",
    "aws-external-anthropic:AddTelemetryDestinationWorkspace",
    "aws-external-anthropic:RemoveTelemetryDestinationWorkspace"
  ],
  "Resource": "*"
}
```

The revised statement does not touch the three read actions: `ListAccountTelemetryDestinations` for `GET` on the collection, `GetAccountTelemetryDestination` for `GET /{id}`, and `ListAccountTelemetryDestinationWorkspaces` for `GET /{id}/workspaces`. Create covers `POST` on the collection, update covers `POST /{id}`, and delete covers `DELETE /{id}`.

Keep `"Resource": "*"`. Apart from the add and remove pair, telemetry destination actions are scoped to the account, and a workspace ARN does nothing for them.